**Q: I just started Claude Academy's AI Fluency for Creative Work course. What's the first framework it gives you for thinking about your work?**

The first analytical tool in that course is the Creative Value Lens. It sorts the value that creative work produces into three kinds: Creative Expression, Human Connection, and Distinctiveness. The course often shortens the first two to Expression and Connection. The tool is introduced in a 10-minute video that examines each dimension, looks at how the three interact, and relates authenticity to the value of creative work. By the end of the lesson, you should be able to take any creative work and analyze it through those three dimensions.